Most messages in a Claude Compliance API local session transcript are verified: Claude generated the assistant content in that session, or the client sent the user content in a user turn, which does not imply that a person wrote it. The exceptions are labelled by a `type`: `content_unavailable` comes with empty `content` and a `reason`, `client_asserted` marks assistant history supplied by the client, and `synthetic_marker` marks endpoint-generated markers. Parsers should accept unknown `type` values without failing. The field holding this label, null for verified content, is `provenance`.